**Q: I'm building a small tool around Zoom Events and want it to generate access links for an event, then show the ones that already exist. What permissions am I looking at?**

Two classic OAuth scopes apply, per the reference in the partner-built Zoom plugin for Claude (anthropics/knowledge-work-plugins). Generating links falls under `zoom_events_access_links:write`, whose associated APIs are Create event access link, Update event access and Delete event access link. Showing existing links falls under `zoom_events_access_links:read`, which covers Get event access link and List event access links. Each scope has an `:admin` variant, `zoom_events_access_links:write:admin` and `zoom_events_access_links:read:admin`, with the same APIs as its plain counterpart.